A comic publisher's production agent was never meant to overwrite finished pages, so that tool had been turned off. Last week a developer sent a short update containing only the tool settings he wanted to change, and the agent started overwriting pages.

He treated the update as a patch. In Claude Managed Agents, in beta on Amazon Bedrock, an update replaces the agent's `tools` (C#, Go: `Tools`). The per-tool entry in `configs` (C#, Go: `Configs`) that disabled overwriting was absent from his request, so it was dropped. A tool whose entry is dropped follows its toolset's settings, and that is how a disabled tool can become enabled.

The repair is to read the agent first, edit what came back, restore the disabling entry, and send all of `tools` that should survive. Every later update to `tools` needs the same care, including one that only sets `{"type": "always_ask"}`.